**The runner filesystem in Claude Code self-hosted environments**

A self-hosted runner is the process that executes Claude Code cloud sessions inside an organization's network, available in public beta on Team and Enterprise plans. Its filesystem should not carry over from one runner restart to the next. A single exception exists: the pre-warmed checkout setup, where the reuse is deliberate. Sharing a filesystem across different owners is never acceptable, with or without that setup.